A developer at a small logistics firm has just put a public URL online to receive chat events from Zoom. A colleague reviewing the work asks a simple question: since anyone on the internet can send a request to that address, how does the app know that a given request really came from Zoom?

The team-chat skill of the partner-built Zoom plugin, kept in the GitHub repository anthropics/knowledge-work-plugins, addresses this on its "Security Best Practices" page. A webhook is a request that Zoom sends to an app's endpoint when something happens. The page advises verifying incoming webhook requests, and it names the method to use: Zoom's verification mechanism for Team Chat subscriptions. For the developer, this means adding Zoom's own check to the endpoint so that each arriving request is verified.